Removing the link between Claude Duet and Shopify's wallet starts at the Claude Duet avatar, the same starting point used to connect it. Selecting payments comes next, followed by choosing Shop Pay. The control that ends the connection is labeled "Disconnect". These steps are for Pro and Max subscribers in the US who connected Shop Pay in the Claude Duet research preview.